**Is there something in Anthropic's SDK that just runs my functions when Claude asks for them?**

*I've got a weekend project with two tools and I'd rather not build plumbing.*

Yes, the SDK's tool runner. When Claude calls one of your tools, the tool runner executes it and sends the result back to the Claude API for you, so you don't handle the exchange yourself.

The alternative is manual handling. There you read the `tool_use` blocks in Claude's response (each one is a request to call a tool), run the tools in your own code, and build the `tool_result` blocks that report what happened, including any errors. Choose that route when you need custom control over tool execution. Without that need, the tool runner is the option to use.